**What does "not allowed to set" refer to?**

Short version: vault credential request, `limited` cloud sandbox, Claude Managed Agents beta, status 403. The message begins `Requests sent from a sandbox with restricted network access are not allowed to set`. Set what, and where?

**Answer:** It refers to the request's `auth` field, spelled `Auth` in C# and Go. The Claude API returns a 403 with that opening when a vault credential request from a `limited` cloud sandbox fails because of what it set in `auth`. This differs from the 403 starting with `The organization that sent this request is not allowed from this sandbox.`, which means that another organization owns the key. The fix is to move the call out of the sandbox; neither `allowed_hosts` entries nor `unrestricted` networking is the right remedy.